# Two startups weigh Linked billing

Linked billing lets a developer stop carrying the cost of Claude usage for customers who have a Claude organization of their own: that usage is charged to the customer's organization. The two cases below reach different answers.

## Case one: a code-analysis tool for engineering teams

Most buyers are Claude Platform customers that already pay Anthropic for their own Claude usage. This is the audience the feature is meant for. The startup pays Anthropic directly with prepaid credits, which meets the condition for offering it; invoiced billing would qualify too. Its next task is registering an OAuth app for the product, since Linked billing is a feature of Claude Platform OAuth and works only through such an app.

Gaps remain. A few buyers are billed through a cloud marketplace, and those organizations can't be billed this way. The nightly jobs use Message Batches, an endpoint that can't bill a customer. The startup serves both kinds of request by sending them as requests it pays for.

## Case two: a recipe assistant for home cooks

Few users have a Claude organization with API usage paid directly to Anthropic. With almost nobody to charge, the founders would keep paying for nearly all requests, so the feature offers them little.

## The caution for both

Linked billing is in beta on the Claude API. Requests that include the `billing_policy` field, which selects the payer, must carry the beta header value `user-profiles-billing-2026-10-01`; other requests don't need it. Claude Platform OAuth is prerelease software offered as a Beta Service, so endpoints, parameters and behavior can change, and it might not be suitable for production use.